Midway through a long working session, an indie game developer wants to let a collaborator message his Discord bot, and he would rather not shut anything down to do it.

He does not have to. The Claude Code Discord plugin, published in Anthropic's claude-plugins-official repository, stores all of its access state in one file:

```
~/.claude/channels/discord/access.json
```

The `/discord:access` skill commands work by editing that file. The plugin's server reads it again each time a message comes in, which is why a change applies without a restart. So the developer can run a command such as `/discord:access allow 184695080709324800`, where the number is the collaborator's Discord user ID, and the server sees the updated list on the next inbound message. The exception is `DISCORD_ACCESS_MODE=static`, which pins the config to what was on disk at boot.